**Mapping the `actor` object to OCSF 1.6.0 in TypeScript**

Security posture activities from Anthropic's Compliance API carry an `actor` object. To express them in the Open Cybersecurity Schema Framework (OCSF), an open schema for security events, your own pipeline performs the conversion after it reads an activity and before it stores it. The function below handles the actor portion.

```typescript
type Obj = Record<string, any>;

const RULES: Record<string, Record<string, string[]>> = {
  user_actor: {
    user_id: ["actor", "user", "uid"],
    email_address: ["actor", "user", "email_addr"],
    ip_address: ["src_endpoint", "ip"],
    user_agent: ["http_request", "user_agent"],
  },
  system_actor: { service: ["actor", "app_name"] },
};

function put(event: Obj, path: string[], value: unknown): void {
  let node = event;
  for (const key of path.slice(0, -1)) node = node[key] ??= {};
  node[path[path.length - 1]] = value;
}

function mapActor(actor: Obj, event: Obj): void {
  put(event, ["metadata", "profiles"], ["host"]);
  const rules = RULES[actor.type] ?? {};
  for (const [field, value] of Object.entries(actor)) {
    if (value == null) continue;
    put(event, rules[field] ?? ["unmapped", "actor", field], value);
  }
}
```

The first line of `mapActor` declares `host`, the OCSF profile (an optional set of attributes) that carries `actor`.

The `RULES` table is keyed by actor type because the rows are conditional. The four user fields apply to a `user_actor` alone, and two of them leave the OCSF `actor` object: the IP address lands in `src_endpoint.ip` and the user agent in `http_request.user_agent`. The `service` row applies to a `system_actor` alone. Its target, `actor.app_name`, is right for OCSF 1.6.0, but OCSF 1.9.0 deprecates it in favor of `actor.application`.

The loop also enforces two general rules. A `null` or missing field yields no attribute. A field with no OCSF attribute, including one the code has never seen, is preserved in `unmapped` under its Activity Feed name, which is how `actor.type` reaches `unmapped.actor.type`.